Claude Enterprise runs the same Claude Code that developers use on the Claude Console API, but places it behind organization-wide controls. Identity and access are centralized through the company's existing identity provider (IdP). Server-managed settings enforce tool, file and MCP (Model Context Protocol) policies on every client without mobile device management (MDM). Spend caps cascade from the organization down to individual users. Claude Code on the Console API, by contrast, gets developers started quickly but leaves governance up to each individual machine.